**Once I approve a net-new company from Prospector, does someone have to retype its name and domain into Common Room?**

Retyping isn't needed. The prospect skill in the Common Room plugin has Claude create approved companies and contacts with the `commonroom_create_object` tool, passing the record's Prospector ID: `prospectorCompanyId` for a company or `prospectorContactId` for a contact. According to the skill, passing that ID makes name, domain, title and firmographics fill in.

This happens only for records the seller has approved. Before the save, the skill tells Claude to check each net-new company by domain for duplicates and to recommend save or skip based on fit.